A tech lead, Samir, commits a settings change that switches on a plugin whose code is hosted outside the team's marketplace. He expects every teammate's Claude Code to download it, and nobody's does.

Claude Code fetches a plugin with an external source only when one of four places sets the plugin to `true` in `enabledPlugins`:

* the user's settings in `~/.claude/settings.json`
* a `.claude/settings.local.json` that git doesn't track
* the `--settings` flag passed at launch
* managed settings

The project's `.claude/settings.json`, where Samir put the entry, is not among them, and committing `.claude/settings.local.json` would not help because git would then track it. A teammate can enable the plugin in user settings or in an untracked local file, pass it with `--settings` for a single session, or the organization can enable it in managed settings for every user the policy covers.